A developer working in React, Next.js, Vue, Angular, Node.js, Python, PHP or Ruby, among other supported options, can scaffold a secure integration of the Intercom Messenger chat widget from Claude Code. The framework of choice goes after the slash command, so a React project would use:

```
/intercom:install-messenger react
```

This command belongs to the Intercom plugin for Claude Code and runs its Install Messenger skill.